Two routes lead a command out of the sandbox in the Python Agent SDK, and they differ in who initiates the exit. In one, the model sends `dangerouslyDisableSandbox: True` and the request passes through permission evaluation, which is the route `allowUnsandboxedCommands` enables. In the other, you list patterns such as `"docker *"` ahead of time, and calls those entries apply to run unsandboxed without model involvement. That list is `excludedCommands`.

```python
sandbox_settings = {
    "enabled": True,
    "excludedCommands": ["docker *"],  # no model involvement
    "allowUnsandboxedCommands": True,  # model must request
}
```